**My tutoring app moves from "hints only" to "full solutions" once a student gives up. Should I swap out the system prompt at that moment?**

Leave it alone if your model supports mid-conversation system messages. The preferred move on the Claude API is to append an entry like this one to `messages`, right after the student's turn:

```python
{"role": "system", "content": "Full-solution mode enabled."}
```

There are two reasons. Prompt caching matches on the request's prefix, and leaving top-level `system` unedited preserves the cached prefix. The appended entry also carries operator authority, so it counts as your application's instruction. The same approach suits any state that you need to inject partway through a conversation. Check the model first, since one without support rejects the request with a 400.